**Is Claude only a chat window? I write code, and the rest of my team mostly works in Office apps.**

Chat is where most people start, but Claude appears in other places too. For you, there is Claude Code, which is Claude in the terminal and editor, meant for engineers and developers. Your teammates can use Claude inside the apps where they already work: it runs in Excel, Word, PowerPoint and Outlook. Beyond those, Claude also runs in Chrome and on mobile. In each case it is the same Claude, shaped for a different kind of work.